**Annotated output: reading a `claude plugin eval` summary**

When Claude Code's `claude plugin eval` finishes a plugin's test suite, it prints a table followed by the location of the report:

```text
CASE        WITH  W/OUT Δ      RUNS COST    NOTES
first-case  1.00  0.33  +0.67  6    $0.61

1 case(s) · mean Δ +0.67 · 74s · $0.61
Report: /Users/you/my-plugin/evals/results/2026-09-10T17-02-11-482Z/report.html
Published: https://claude.ai/... · keep local next time with --no-publish
```

`WITH` is the case's score with the plugin loaded. That set of runs is called the with-arm. `W/OUT` comes from the without-arm, the no-plugin baseline in which the same case is repeated with no plugin. Some cases skip the baseline and run the with-arm alone.

`Δ` is the difference between the two, and a positive value means that the plugin raised the score. Here it added 0.67. Had both columns read 1.00, the case would have passed for reasons other than the plugin.

`RUNS` is 6: three in each arm. `COST` is a list-price estimate of the model calls.

`NOTES` draws on the with-arm. It shows the explanation from the highest-weight failing grader, or the run's error.

`Report:` is the path to an HTML file under `evals/results/`. `Published:` is a claude.ai URL that appears only for accounts that can publish reports, and the `--no-publish` flag keeps a report local. Open the URL if there is one, or the path otherwise. The report lists every run with each grader's verdict and explanation, and for an `llm` grader it adds the judge's votes and the excerpt that the judge examined.